A freelance writer named Elliot used Claude Code on the web, on an individual plan, to generate a set of scripts in a cloud session he had started without a repository. While tidying his session list he nearly deleted it, forgetting that the files were not on GitHub.

The 2.1.359 release of January 5, 2027 gave Claude Code on the web two safeguards. One is a warning before you archive or delete a cloud session with files that aren't on GitHub. It appears only for some sessions started without a repository on individual plans. The other is a notice in some cloud sessions when their unpushed work or files could soon be lost, and it says how to keep them. Both cover only some sessions, so Elliot should not take silence as proof that his files are saved elsewhere.